# Bug tracker digest: four tickets from a streaming chat app

The app streams responses from the Claude API with server-side fallback, the beta (`server-side-fallback-2026-07-01`) that retries a classifier refusal on another model named through `fallbacks`.

**Ticket 1: the "answered by" badge shows the wrong model.**
The badge read the model from the `message_start` event. When a fallback happens partway through a stream, that event has already gone out naming the requested model. *Resolution:* take the model from `to.model` on the last `fallback` block.

**Ticket 2: the dashboard counts refusals that never happened.**
Every `fallback_message` entry was logged as a declined request. Some of those turns were answered by the fallback model and had no `fallback` block. Sticky routing had sent them straight to that model, so nothing declined. *Resolution:* identify such turns by the `fallback_message` entry and record them separately. When the entry accompanies a response that is still a refusal, the fallback model declined too, and the request needs rephrasing.

**Ticket 3: a refusal during a tool call reached the user.**
The refusal arrived while a tool-use block was open in the stream, and server-side fallback doesn't retry that case. *Resolution:* the app retries the request itself and redeems the fallback credit.

**Ticket 4: fallback answers seem to ignore our effort setting.**
No error was logged, and none is raised. An effort or thinking value that the fallback model doesn't support drops to that model's default. *Resolution:* set the field on the `fallbacks` entry for that model.